**I built a to-do list from every control the Compliance API rates `not_attested`, and a teammate says some show as Descriptive on the Security posture page. Did I mess up?**

Your list probably includes `attestation_not_enabled` entries. Two manual-control statuses share the `not_attested` rating. Status `not_attested` means no attestation is in effect, and the page labels it Not attested. Status `attestation_not_enabled` means nobody can attest to the control, and the page labels it Descriptive. Filter on `status` to drop the second group.

Manual controls rated `passed` also come in two statuses: `attested_completed`, where a Completed (`completed`) attestation is in effect, and `attested_accepted_risk`, where an Accepted risk (`accepted_risk`) attestation is in effect.